**`parent_task_id`, `run_id`, `origin.runId` and `subagent_type`**

`parent_task_id` names the subagent task that launched a task. Version 0.3.292 of the TypeScript Claude Agent SDK added it to `task_started` events and `background_tasks_changed` entries. `run_id` on background task events and `origin.runId` on task notifications came in the same version, letting a host tell a resumed task's runs apart. `subagent_type`, optional, was added to `background_tasks_changed` task entries in version 0.3.293, so hosts could name each subagent's type without pairing with `task_started`.